**Q: A colleague insists every URL on a Claude federation issuer has to be publicly resolvable, no exceptions. True?**

Only for URLs that Anthropic fetches. In Workload Identity Federation, a fetched issuer or JWKS (public key set) URL must use `https`, port 443, and a public DNS hostname that resolves to public IP addresses. IP literals are not accepted.

The exception depends on the issuer's JWKS source. With `explicit_url` or `inline`, Anthropic compares `issuer_url` as a string, so it may reference an internal hostname. Under `explicit_url`, the JWKS endpoint is still fetched and must meet all the constraints. Under the default `discovery` source, the issuer URL must meet them too.